A bare transcript of a Claude Managed Agents session, with your prompt followed by the agent's answer and no quotation marks, takes four choices in the `ant` CLI. Name the event types you want (`user.message` and `agent.message`), pick the first content block's text from each, print it unquoted, and override the interactive explorer. Wait until the agent has answered, then pass those choices to `ant beta:sessions:events list`:

```bash
ant beta:sessions:events list --session-id <session_id> \
  --type user.message --type agent.message \
  --transform 'content.0.text' --raw-output --format auto
```